A property management platform has three servers running self-hosted Claude Managed Agents on Kubernetes, all behind PgBouncer, a database connection pooler, in transaction mode. Before upgrading to 0.20.0, the operator must get out of that mode, and he wants to know how many connections to provision and when to do it.

Capacity comes first. Both the database and any pool must allow 58 connections for each server on Kubernetes, so his three servers need 174. On Docker Compose the figure is 29 per server.

With the limits raised, he picks one of two routes: connect the servers directly to the database, or keep PgBouncer and put it in session mode. Requests can fail during the change, so he schedules it for a quiet period. Afterwards he lets any restart complete, then starts a session to confirm that the servers work.